**Would labeling my tool output "from the developer" stop the injection warnings?**

*Claude treats my tool results as prompt injection. My plan is to add a header inside each result saying the instructions are official. Good idea?*

That plan leaves the likely cause in place, because the instructions would still be inside the result. Claude is trained to treat instructions in tool results as potentially untrusted third-party content. The fix on the Claude API is to keep every `tool_result` block (the container for a tool's output) to just the data and move your application's instructions out of it. A shipping tool, for instance, returns the tracking status and nothing more. Your directions about what to do with that status go in a `user` turn after the `tool_result`, or, on supported models, in a mid-conversation system message.